**Cloud scheduled tasks in Claude Code: environments and network access**

Cloud scheduled tasks in Claude Code run their scheduled runs in the same cloud environments as other cloud sessions, and the same network access levels apply to them. A cloud environment is the configuration that allows or denies network access, sets environment variables, stores network secrets, and runs a setup script. **Limited** is one such network access level, under which sessions reach package registries and other allowlisted domains, and **None** is another.